When a new scheduled task in Claude Desktop, or a project that has a main chat, starts in Auto mode, the organization's managed configuration can be the reason. The Claude Desktop release of 2026-12-22, numbered v19.56994.1 and also covering 19.56994.0, tied this starting mode to one administrator setting. Both began in Auto mode if `autoModeEnabled` was `true`.